A campus laundry-availability checker is written in TypeScript and runs on `claude-haiku-5-5`. Its author learned that throwing `ToolError` gives Claude an error result and keeps the run alive, so he used it everywhere, including in the method that lists open tabs. The first time that method threw, the whole run ended.

In the SDK browser toolset class (beta, Python and TypeScript), the state report method is a special case. That method is `browserState` in TypeScript and `_browser_state` in Python. If it raises any exception at all, `ToolError` included, the SDK raises `ToolsetUsageError`. Claude reads nothing, the run stops, and the error reaches whatever code called the tool runner or `toolResult`.

Throwing `ToolError` stays the right move inside action members such as `navigate`. In `browserState`, he catches failures from his tab lookup so that the method returns a report.